**Q: Smallest possible `server.py` for an MCP server in Python?**

With version 2 of the MCP Python SDK, it needs an import, a line that creates the server, and a line that starts it:

```python
from mcp.server import MCPServer

mcp = MCPServer("rooms")

# your tools go here

if __name__ == "__main__":
    mcp.run()
```

`mcp = MCPServer("rooms")` creates the MCP server, here one for booking meeting rooms. `mcp.run()` starts it, and it sits under the `if __name__ == "__main__":` check at the bottom of the file. This server has no tools yet. Define them between those two parts using the `mcp` variable: each tool is a Python function with `@mcp.tool()` on the line above it.